**`claude daemon status` and `claude daemon logs`**

Both commands inspect the supervisor, the Claude Code process that hosts background sessions. `claude daemon status` prints the supervisor's state, version, socket directory, and worker count. `claude daemon logs` follows the supervisor's log file, `~/.claude/daemon.log`, and prints new lines as they arrive until you press `Ctrl+C`.

```bash
claude daemon status
claude daemon logs
```